**Is the Celigo connector for Claude read-only? I keep seeing tool names that start with "list."**

No. Many tool names in the Celigo connector for Claude begin with "list," but the connector also has two deletion tools, delete_resource and delete_lookup_cache_data. It offers install_template as well, whose name points to installing a template rather than reading data. Two further tools outside the listing group are get_schema and get_skill. Celigo's Claude marketplace listing describes the connector as a way to build and manage automations across hundreds of apps, with integrator.io as Celigo's automation platform.